To remove a credential from a Claude Tag Bundle at the command line, send a `DELETE` request to `api.anthropic.com` with both identifiers in the URL, the version and beta headers, and an `Authorization: Bearer` header carrying the API key:

```bash
curl https://api.anthropic.com/v1/organizations/claude_tag/bundles/$BUNDLE_ID/credentials/$CREDENTIAL_ID \
    -X DELETE \
    -H 'anthropic-version: 2026-10-21' \
    -H 'anthropic-beta: experimental-claude-tag-2026-10-21' \
    -H "Authorization: Bearer $ANTHROPIC_API_KEY"
```

This command calls the Claude API's beta Delete Bundle Credential endpoint, and its effect is irreversible.